The checkbox labeled **See, create, edit, and delete your Anthropic-managed Claude Platform resources** may be part of Google's consent screen when you open the Claude Console for Claude Models on Google Cloud (Anthropic managed). Choose the same Google account you use in the Google Cloud console. If the checkbox is shown, select it before clicking **Continue**. Leaving it empty keeps the Claude Console from connecting, and you're asked to try again.